**I've written grant applications for years, and a list of names isn't much help to me. How deep does Community Funding NZ go on each funder?**

Community Funding NZ, All Too Human's plugin in the Claude marketplace, holds considerably more than names. Each funder's record covers what they fund, where they fund it, who is eligible and the typical amounts. It also covers the funder's own priorities and preferred language, the common mistakes that get applications declined, and the required documents.

Two kinds of information are less complete. The actual application form questions are there in many cases, which means not for every funder. Funding rounds, with opening and closing dates, are included where All Too Human has them.